Consider a team with two requirements for its Claude agent: no hand-written agent loop or tool execution, and a process that the team itself operates. The Messages API fails the first requirement, since the developer writes the loop and runs the tools there. Claude Managed Agents fails the second, since Anthropic hosts the loop, tool execution, and runtime. Both requirements are met by the path between them, the Claude Agent SDK.